**Questions and answers: follow-ups and exports in portfolio-rebalance-review**

*Does the skill run every follow-up it mentions?*
No. The portfolio-rebalance-review skill in Anthropic's Claude for Financial Advisors plugin has Claude name each option plainly and carry out only the ones the advisor accepts.

*Where do accepted follow-ups end up?*
A further read, which is an extra analysis from the analytics platform, goes into the review file's Further reads section and is framed as the platform's own finding. An alternative rebalance approach is set beside the plan it is an alternative to. The comparison of current against proposed holdings is folded in where Step 4b, the step that runs it, says.

*Which formats can the advisor get besides markdown?*
At the close Claude asks about exporting the draft plan to Excel and/or converting the rationale memo to Word/PDF. An analysis-only pass writes neither document, so there the question concerns converting the drift analysis to Word/PDF. Claude creates none of these unless the advisor asks.

*What does an export include?*
Claude is told to confirm the scope before generating it: this review only, or everything in the session. It asks once, and only where the ambiguity is real.

*How does the Excel file treat text that resembles a formula?*
Security names or notes taken from a pasted or uploaded holdings list may start with `=`, `+`, `-` or `@`. Any such cell is written as text, using either a leading apostrophe or the writer's explicit string type. It is never written as a formula.